A reimbursement analyst compares a raw file with the table loaded from it and finds far fewer columns in the table. She asks whether data was lost by mistake.

The table is `pfs` in the fraud-detection skill of Anthropic's anthropics/healthcare repository, and the narrowing is deliberate. Its raw file opens with a 10-row title/copyright preamble and has 32 positional columns. The skill ingests it with:

```
opts:{skip:10, all_varchar:true}
```

A `select` then projects the roughly 10 columns that detectors, the skill's deterministic claims checks, actually use.

Other tables need no such handling. The `leie`, `article_x_*`, `lcd*` and `ncd_*` tables have a clean header in row 1, so the skill loads them into DuckDB with plain `read_csv(header=true)`. The ingest options differ from table to table because each file has its own quirks.